**Our on-call runbook says "404 from Claude Mythos 5.1 on the Claude API: enable data retention." Is that step right?**

It skips a check. Claude Mythos 5, 5.1 and 5.2 require 30-day data retention unless your organization qualifies to use them with zero data retention, and they do return a 404 `not_found_error` when your retention configuration doesn't meet that requirement. The same 404, however, can mean that your organization has no access to the model.

Rewrite the runbook so the first action is asking your Anthropic account team to confirm access, and retention is changed only after they do. The order matters because enabling 30-day retention on a workspace covers that workspace's requests to every model, not just Claude Mythos 5.1.